An identifier beginning with `msg_` reaches a raw HTTP client before any text of a streamed Claude API reply does. It is the `id` of the message, and it sits in a `message` object next to `"type":"message"`. A client that tags its logs with the id can read `message.id` from the very first Server-Sent Event (SSE) of the stream, which is `message_start`. In abbreviated form:

```
event: message_start
data: {"type":"message_start","message":{"id":"msg_...","type":"message",...}}
```